`ElicitRequestFormParams` holds the parameters of a form-mode `elicitation/create` request, which a Model Context Protocol (MCP) server sends to get non-sensitive information from the user via the client. A single-field example from the 2026-07-28 specification asks for a GitHub username. The `message` explains the request, `requestedSchema` declares one string property called `name`, and the `required` array lists that property.

```json
{
  "mode": "form",
  "message": "Please provide your GitHub username",
  "requestedSchema": {
    "type": "object",
    "properties": {
      "name": {
        "type": "string"
      }
    },
    "required": ["name"]
  }
}
```